Check the old release's version before you start its server in a restore of self-hosted Claude Managed Agents. Releases earlier than 0.16.0 use earlier service and command names, and those apply from the server start through the rest of the restore on both Kubernetes and Docker Compose. To run the server alone on Docker Compose, name its service, `cma-server`:

```bash
docker compose up --build -d cma-server
```

A stack that uses `docker-compose.scale.yml` also needs its load balancer, which you start by appending `lb`.